**`BetaManagedAgentsBedrockSession`**

`BetaManagedAgentsBedrockSession` is the object type returned by Archive Session, the beta Claude API endpoint `POST /anthropic/v1/sessions/{session_id}/archive`. The object represents a Managed Agents `session` on Amazon Bedrock. In the example 200 response its `type` field holds the string `session`, alongside the session's `id`, as this excerpt shows:

```json
{
  "id": "sesn_011CZkZAtmR3yMPDzynEDxu7",
  "type": "session"
}
```